**`compact-2026-09-04` may stay, compaction on demand may not**

`compact-2026-09-04` is the beta header for compaction on demand, and a Claude Messages API request on a message thread (beta) can still send it. The feature itself can't be used there. With `thread` in the request, the API returns a 400 error if the `compaction` parameter is set or if a `compaction` block carries a `signature`. Compaction on demand is the only feature that adds a `signature` to such a block.